**`setting up uid map` and `RTM_NEWADDR` errors from bubblewrap on Ubuntu**

On Ubuntu, bubblewrap, a package used for Claude Code's Bash sandboxing, may print `setting up uid map: Permission denied` or `loopback: Failed RTM_NEWADDR: Operation not permitted`. Run `sysctl kernel.apparmor_restrict_unprivileged_userns`; a result of `1` shows that AppArmor's user namespace restriction is active. Claude's shell commands get no sandbox while bubblewrap is blocked this way, except when `sandbox.failIfUnavailable` is turned on. Claude Code's own message for the condition reads `Ubuntu's AppArmor restriction on user namespaces stops bubblewrap here`.